**Q: I heard some skills in Anthropic's Small Business plugin just run other skills in sequence. True? And how is the set organized?**

A: True. Eleven of the plugin's 44 skills are workflows that chain other skills together, with an approval checkpoint at every step. Two examples are close-month and plan-payroll.

The full set of 44 is divided into seven groups:

- Finance: 12
- Sales & leads: 8
- Marketing: 8
- Customers & proposals: 4
- Operations & hiring: 5
- Briefings: 2
- Setup & building: 5

The eleven workflows are counted within these groups. Both close-month and plan-payroll, for instance, belong to Finance.